Last week a communications officer at a nonprofit ran a search across her organization's scattered materials and received a report of what turned up. Now she wants written guidelines and wonders whether that work has to be repeated. It does not, if the report came from the discover-brand skill in Tribe AI's Brand Voice plugin for Claude Cowork.

When such a discovery report is provided, the plugin's guideline-generation skill tells Claude to treat it as the primary input. The reason is that its sources are already triaged and ranked, so the ranked sources can be used directly. Claude is to extract three things from the report: the pre-triaged sources, the conflicts and the gaps. The report need not be the only basis, because the skill also says to supplement it with additional analysis as needed.